**I just inherited a self-hosted Claude Managed Agents deployment that sends everything through a gateway our team built. People want the latest model. Will the server simply pass its name along?**

You need to add the model first. With `inference.provider` set to `gateway`, model calls go to a model gateway that you run, and every model that you use belongs in the `model_map` setting. A model released after your server version follows that same rule, so add it to `model_map` exactly as the existing models were added, then restart your servers.

Advice about `model_id_overrides` applies to `vertex` and `foundry`. A gateway named in `ANTHROPIC_BASE_URL` under the `anthropic` provider is also a different setup from the `gateway` provider.